Lining up a shape or line with the edge of some slide text means dealing with the padding inside the text box. One approach shifts the shape by enough to compensate. The other removes the padding by giving the text box this setting:

```
margin: 0
```

Forgetting this padding is listed as a common mistake in the `pptx` skill, the PowerPoint instructions for Claude in Anthropic's anthropics/skills repository.